**A nonzero Claude Code exit in Python**

If the Claude Code process ends with a nonzero exit code while a Python application is using the Claude Agent SDK, and the CLI reported no error result first, the application sees text like this:

```
Command failed with exit code 1 (exit code: 1)
Error output: Check stderr output for details
```

There is no need to parse the number out of the message, because the exception exposes it as `exit_code`. The exception raised in this case is a bare `ProcessError`.